**Blocking telemetry and nonessential services in Claude Desktop on 3P**

Essential and nonessential telemetry are blocked by different settings in Claude Desktop on 3P (third-party deployments): `disableEssentialTelemetry` for the first and `disableNonessentialTelemetry` for the second. Nonessential services have a key of their own, `disableNonessentialServices`. The organization's UUID is set with `deploymentOrganizationUuid`. All four fall under Telemetry & updates and work with the Admin Console, in addition to an MDM profile, the local configuration file or a bootstrap server unless a key's label states an exception.